**Anthropic Java SDK 2.49.0**

Version 2.49.0 of the Anthropic Java SDK was released on 2026-07-16. It added API support for dreaming and for MCP Tunnels, where MCP stands for Model Context Protocol. Among the SDK's helpers, it added a session delta accumulator for `agent.message` previews.